A general counsel at a private company has inherited nine subsidiaries formed in several states, and nobody can tell her which government filings come due this quarter. She wants one list that covers all of them.

The entity-compliance skill is built for this. It belongs to the corporate-legal plugin, also called the Corporate Counsel plugin, in Anthropic's GitHub repository anthropics/claude-for-legal. The skill is an entity compliance tracker. It maintains a file named `compliance-tracker.yaml`, built from the entity table in the plugin's practice profile, and calculates filing deadlines by entity and by jurisdiction. It then surfaces what is due in the next 30, 60 or 90 days. The skill warns that its reference deadlines can change, so she confirms each one with her registered agent or the relevant Secretary of State before relying on it.